A wedding photographer files inquiries under one tag in her inbox. A search of that tag comes back with nothing, though she remembers seeing couples write in. She doesn't know whether business has dried up or the search went wrong.

According to the "Absent is not zero" file in Anthropic's Small Business plugin for Claude, an empty result and a failed query look identical, so the plugin's skills must cross-check before reporting nothing. If a label search returns zero but the label itself reports messages, "the query is wrong, not the mailbox." The file records a case where a label search by ID returned nothing and the skill concluded there were no leads, while 201 real inquiries sat under that label. It adds that "No results" is a claim about the business and deserves the same scrutiny as any other.